# How to plan with Opus and build with Sonnet in Claude Code

The `opusplan` alias switches models as you enter and leave plan mode. On the Anthropic API, `opus` resolves to Opus 5.6 and `sonnet` to Sonnet 5.6.

**1. Select the alias.**

```
/model opusplan
```

**2. Plan.** In plan mode, Claude Code uses `opus` for complex reasoning and architecture decisions, for up to 200K tokens of conversation.

**3. Execute.** In execution mode, Claude Code moves to `sonnet` automatically for code generation and implementation.

**4. Compact when the conversation is long.** Beyond 200K tokens, plan mode runs on `sonnet` as well. Run `/compact` to plan with `opus` again.

**5. Request more context if needed.** Where `opus` and `sonnet` lack the 1M context window by default, ask for it with:

```
/model opusplan[1m]
```

The larger window leaves the planning threshold unchanged, so Sonnet still handles plan mode past 200K tokens.

**6. Check your allowlist.** The `availableModels` setting limits which models are selectable. On the Anthropic API and Claude Platform on AWS, if it blocks the Opus version you would plan with, plan mode picks the newest Opus version the list permits. With `["sonnet", "claude-opus-4-6"]`, that is Opus 4.6. The substitution happens only when the list also allows your default Sonnet version. When no Opus version qualifies, planning runs on Sonnet.